**Q: Where can I host the Managed Agents MCP server for claude.ai, and what has to be configured?**

The `Dockerfile` in the `managed-agents/mcp-server-typescript` quickstart (Anthropic's claude-quickstarts repository) targets Fly, Railway, Render and Cloud Run. Set these as secrets on the platform:

- `ANTHROPIC_API_KEY`
- `CLAUDE_ENVIRONMENT_ID`
- `MANAGED_AGENTS_MCP_TOKEN`
- `ALLOWED_HOSTS`
- `ALLOWED_AGENT_IDS`

The image sets `HOST=0.0.0.0`, and the server will not start on a non-loopback host until `ALLOWED_HOSTS` names the public hostname. Terminate TLS in front of it. Before deploying, note that the server's Anthropic credentials can see every agent and session in the workspace, and with no allowlist so can the caller; `ALLOWED_AGENT_IDS` narrows access to the agents you name.